The mcp-integration skill in the plugin-dev plugin ends with one line of guidance for Claude Code plugin authors: "Focus on stdio for custom/local servers, SSE for hosted services with OAuth." Both names are Model Context Protocol (MCP) server types. A stdio server runs as a local child process, and SSE (Server-Sent Events) connects to a hosted MCP server with OAuth support.